**Which proxy settings have no fallback value?**

*One team runs the MCP tunnel proxy on Helm, another on Compose. I'm writing a shared template. Do the mandatory fields differ?*

They're the same four in both deployments, and none of them has a default:

- `listen_addr`: the address and port to listen on
- `tls.cert_file`: path to the server TLS certificate
- `tls.key_file`: path to the server TLS private key
- `routes`: the map of subdomain or full hostname to upstream URL

What differs is delivery. Under Compose the proxy reads `/etc/mcp-gateway/config.yaml`. Under Helm you set `gateway.config.*` values, which populate the rendered ConfigMap the proxy reads. Add `tunnel_domain` too if your `routes` keys are bare subdomains. MCP tunnels on Claude Platform are in research preview.